**We've got a module that runs without crashing but returns wrong numbers, and honestly it's a tangle to read. Can the Claude API's text editor tool help with that, or does the error have to be obvious?**

Both problems are in scope. For debugging, the text editor tool lets Claude identify and fix bugs across a range that runs from syntax errors to logic issues, and wrong output from code that runs belongs to the second group. For refactoring, Claude can improve structure, readability and performance through targeted edits.

In practice, you add the tool (`str_replace_based_edit_tool`) to your Messages API request and describe the symptom. Claude examines the module through `view` commands, then may request changes with commands such as `str_replace`. Your application executes each request and returns the result.